**I'm new to building Zoom meeting features in C++ on Windows. Do I have to learn a different approach for each feature, or is there something that ties them together?**

One approach covers them all, according to the guide "SDK Architecture Pattern: The Universal Implementation Formula". That guide is part of the Zoom plugin, kept under `partner-built/zoom-plugin` in Anthropic's knowledge-work-plugins GitHub repository. It says the Zoom Windows Meeting SDK follows a single consistent architectural pattern that applies to every feature. Its claim is that a developer who understands this pattern can implement any feature simply by reading the SDK's `.h` header files, where the controller interfaces and event listener interfaces are declared.